A support engineer receives two reports about the same Claude Code plugin and assumes they are separate bugs. One user pasted this line from `/plugin`:

```text
skills path couldn't be checked: /home/user/my-plugin/skills (ELOOP)
```

The other ran `claude plugin list` and pasted this:

```text
Path not found: /home/user/my-plugin/skills (skills, ELOOP)
```

These are two wordings of one error. Both name the path that Claude Code couldn't check and the code that the operating system returned, here `ELOOP`. Despite the words "Path not found" in the `claude plugin list` output, the operating system returned an error other than "not found". `ELOOP` means a symlink in the path points at itself or forms a loop, and the fix is to replace it with a real folder or delete it.